Where does the advice show up after a Claude Managed Agents session consults its advisor model? It appears on the session's event stream, in the form of thread events. A logging or monitoring component for such a session therefore follows the stream and does not parse a response for advice blocks. Only the Messages API version of this beta feature places the advisor's guidance in the response, as blocks named `advisor_tool_result`.